Logs from a photo booth rental company show the pointer reported at x = 2000, although the pictures Claude receives of the template editor are only 1280 pixels wide. The TypeScript code converts incoming clicks and forgets the outgoing position.

Drivers for the computer toolset (beta, TypeScript and Python SDKs) convert both ways when screenshot and display sizes differ. The `cursor_position` tool must report screenshot pixels:

```typescript
import { ToolError } from "@anthropic-ai/sdk/helpers/beta/toolsets";

const SCREENSHOT_SIZE = { width: 1280, height: 720 };
const DISPLAY_SIZE = { width: 2560, height: 1440 };

function toScreenshot(x: number, y: number): [number, number] {
  return [
    Math.floor((x * SCREENSHOT_SIZE.width) / DISPLAY_SIZE.width),
    Math.floor((y * SCREENSHOT_SIZE.height) / DISPLAY_SIZE.height)
  ];
}

function toDisplay(coordinate: number[]): [number, number] {
  const [x, y] = coordinate;
  const { width, height } = SCREENSHOT_SIZE;
  if (x < 0 || x >= width || y < 0 || y >= height) {
    throw new ToolError(`[${x}, ${y}] is outside the ${width}x${height} screenshot`);
  }
  return [
    Math.floor((x * DISPLAY_SIZE.width) / width),
    Math.floor((y * DISPLAY_SIZE.height) / height)
  ];
}
```

With `toScreenshot()`, x = 2000 is reported as 1000. The companion `toDisplay()` handles points from Claude and throws `ToolError` for any outside the screenshot.